Two backend engineers at a ticketing company disagree about where a prompt mentioning both "webhook" and "websocket" will land. They are using the example router for the `zoom-general` skill from the partner-built Zoom plugin in Anthropic's knowledge-work-plugins repository.

When the query shows no meeting or video SDK signal (a keyword flag), `pickPrimarySkill` tests the remaining signals in a fixed order and returns the first match: `virtual-agent`, `contact-center`, `zoom-apps-sdk`, `zoom-rtms`, `zoom-team-chat`, `phone`, `zoom-cobrowse-sdk`, `zoom-ui-toolkit`, `probe-sdk`, `zoom-websockets`, `zoom-webhooks`, `zoom-mcp/whiteboard`, `zoom-mcp`, `zoom-rest-api`, `zoom-oauth`.

Their prompt therefore gets `zoom-websockets` as its primary skill, because it sits one place ahead of `zoom-webhooks`. The same ordering puts `virtual-agent` ahead of `contact-center` and `zoom-mcp` ahead of `zoom-rest-api`. If no check matches, the function falls back to `zoom-general`.